**Adding a repository to a running cloud session: read-only private repositories**

Adding a repository to a Claude Code cloud session that is already running was improved in version 2.1.283, dated September 25, 2026. The change covered private repositories for which the user's GitHub account has read access but no push access. After the release, such a repository attached to the session for reading.